**Q: Just installed Claude Code, typed `claude`, got `claude: command not found`. Failed install?**

When this message appears right after installing, the cause is your open shell. The Claude Code installer added `claude` to your PATH, the list of directories where the shell looks for commands, but the current shell has not picked up the change yet. Either open a new terminal or reload your shell configuration in the one you have open:

```bash
source ~/.zshrc
# or, for bash
source ~/.bashrc
```

On Windows, close PowerShell and reopen it. Then run `claude` again.